**Three checks a commerce agent's test suite should carry**

A deployment built on the commerce-agents packages should test caching three ways, according to the commerce-prompt-caching skill. One check builds prompt and tools twice, compares bytes, inspects cache marks and confirms that non-prompt settings have no effect; the reference version is `tests/test_role_registries.py`. Another exercises the block builders, context clock, rolling cache marker and its skip cases, as `commerce-common/tests/test_prompt_assembly.py` does. The third holds the shopping and merchant loops to identical blocks, marker and clean history, which is the job of `tests/test_turn_loop.py` in Anthropic's repository.